**Worked example: reviewing Claude's output in a Cowork project thread**

Priya's organization deploys Claude Desktop with its own model provider and has turned on the project coordinator. Page comments, `/diff` and self-updating web pages, as described here, need both conditions. In a thread of her Cowork project, Claude has made a Word report and a web page.

**Commenting on the report.** Priya opens the Word document, which appears as its text, so she selects **Layout** first. She clicks page 3 and describes the change she wants. For a PDF or PowerPoint presentation that Claude made, she would simply open the file, click the page and describe the change. Without the project coordinator, **Files** in a project on her computer would show the pages of Word, Excel and PowerPoint files once Claude's workspace is set up there.

**Checking the edits.** To see what Claude changed in the project's folders, she types this in the thread:

```
/diff
```

The thread also says **Updated project memory**, because Claude changed the index of the project's memory. Selecting it shows the change.

**Watching the web page.** She opens the page from **Files** (Claude's message works too), and Claude's next revision shows by itself. Then she clicks in the page. It now stays as it is, since it may hold something she typed, and the file may be marked **Out of date**. Once Claude is done or waits for her answer, the new version shows after she clicks or types in the message box. Had she typed in the page, the old version would stay, with her text. In both cases **Reload** shows the new version at any time and discards what she did in the page.